Every Friday, a recap of ticket sales kept arriving for a music festival that had ended, although the events company's developer had already deleted the festival's claude.ai project from a script. He suspects the deletion silently failed.

The deletion may well have worked. In a Claude Enterprise organization, using the Compliance API's Delete project endpoint on a project in the new projects experience ends some of the project's scheduled tasks, while others can keep running. A recurring task that outlives its project matches that behavior.

The fix sits with the person who set up the recap: the user who owns a task can delete it in claude.ai. For future festivals, the teardown script can send the project's task owners a reminder to check for their scheduled tasks in claude.ai and delete any that are still active. A 200 from Delete project already confirms that the project is gone.